**A specialist team that handles one item at a time**

A requested group of helper or specialist agents in Claude Managed Agents (beta) may process items singly, which can resemble a one-question-at-a-time agent. The group still counts as a team, and its dynamic workflows stay on. Switching them off is reserved for a lone agent that splits the reading for a question among its own copies. For the team, the entry in the `multiagent` block, written as a Python SDK dictionary entry, is therefore:

```python
"workflows": {"type": "enabled"}
```